# SSO, groups and roles: how access to Claude Cowork is decided

Two systems govern access to Claude Cowork, Claude's product for delegated multi-step knowledge work, in a Claude Enterprise organization. Single sign-on (SSO) answers whether a person can log in. Role-based access controls (RBAC) answer which Claude product surfaces that person can use after logging in, and Claude Cowork is one of those surfaces.

**Groups are the unit of RBAC.** RBAC references groups from the organization's identity provider (IdP), not individual users, so the groups are created before RBAC is configured. Nesting is unsupported: if one IdP group contains another group, only the direct members sync.

**Built-in and custom roles behave differently.** A user on a built-in role has Claude Cowork whenever it is switched on org-wide. Control by group comes from custom roles: an admin creates a role with the Claude Cowork capability and assigns it to groups. If Claude Cowork is currently off, it should remain off until users have been migrated to custom roles, because switching it on would give it to everyone on a built-in role.

**Permissions add up.** Roles are additive. Someone who belongs to several groups holds the union of the permissions those groups grant, so membership in one group whose role has the Claude Cowork capability is enough.

**Spend limits follow a separate rule.** When a user belongs to more than one group that has a spend limit, a single org-wide setting picks whether the higher or the lower group limit applies. The setting is named "Member limit from groups" and is found under Spending defaults in Organization settings > Usage.